**I clear old tool results with `clear_tool_uses_20250919`. After adding `thread`, I get 400s. Is context editing incompatible?**

Almost entirely. On message threads (Messages API beta, header `message-threads-2026-08-12`), the single permitted context editing setup is `clear_thinking_20251015` with `keep: "all"`.

A request that includes `thread` is rejected with a 400 error in each of these cases:

- It uses `clear_tool_uses_20250919`, which is your situation.
- It uses `clear_thinking_20251015` with a `keep` value other than `"all"`.
- It uses `clear_thinking_20251015` and omits `keep`.

You'll have to pick for that conversation: remove the tool-clearing edit and keep the thread, or keep the edit and send the full conversation without `thread`.